`maxLength` and `minLength` pass through the Claude API without an error when they appear in a structured outputs schema, yet the API doesn't enforce either one. With the fragment below, the request is accepted, but nothing guarantees a headline of 10 to 60 characters. Verify string lengths in your own code. Some rules differ on Claude 5.5 and earlier models.

```json
{ "type": "string", "minLength": 10, "maxLength": 60 }
```